The computer toolset class is a beta feature of the Claude Python and TypeScript SDKs, made for `computer_toolset_20260801`, the toolset version of the computer use tool. Anthropic recommends beginning with the SDK toolsets, either from a partner's integration or from the SDK's computer toolset class. Handling Claude's tool calls in your own code remains the alternative.